Moving a board-game rules helper from Amazon Bedrock (bedrock-runtime) to Claude Platform on AWS looked simple until the developer reached a file mapping each model to a backup for unanswered questions. How much of the file carries over?

The file supports fallback, which means sending a request to another model after a classifier refusal. In a refusal, a safety classifier declines and the Messages API returns HTTP 200 with `stop_reason` set to `refusal`. The list of models with these refusals on Claude Platform on AWS is the bedrock-runtime list without Claude Mythos 5.2 and Claude Mythos 5.1. Nine models remain: Claude Fable 5.2, 5.1 and 5, Claude Opus 5.6, 5.5 and 5, Claude Sonnet 5.6 and 5.5, and Claude Haiku 5.5.

So the two Claude Mythos rows have no counterpart on the new list, and the other nine match. A backup model might be less capable than the first.